**Side by Side: Compaction Options for a Tool Runner Conversation**

Compaction condenses a long conversation so that an agent can keep working. The Claude SDK tool runner (beta), which runs the tool-use loop for you, supports compaction as well as streaming. Two compaction options are current and one has been removed.

| | Server-side | On demand | Old client-side option |
|---|---|---|---|
| How to use it | A `compact_20260112` edit in `context_management` | Call `compact_before_next_turn()` or `compactBeforeNextTurn()` on your own schedule | A runner option in earlier releases |
| Beta | `compact-2026-01-12` | `compact-2026-09-04` | Not applicable |
| SDK versions | Check your SDK | `anthropic` 1.7.0 and later; `@anthropic-ai/sdk` 0.127.0 and later | Gone from Python 1.0.0 and from the TypeScript and Ruby releases that send API version `2026-10-21` |

**The betas are not interchangeable.** The two on-demand methods need `compact-2026-09-04` in place of `compact-2026-01-12`. Copying the beta name from a server-side setup into code that calls `compactBeforeNextTurn()` pairs the method with the wrong beta.

**On-demand compaction has its own availability.** The models and platforms that support it are named under Availability at `https://platform.claude.com/docs/en/build-with-claude/compaction-on-demand`. Confirm yours before you depend on it.

**Choosing.** Pick on-demand compaction when your code knows the right moment, such as the point where a coding agent finishes one task and is about to begin another. Server-side compaction suits an agent that has no such moment to pick, since it is set in the request through `context_management`.

**Older code.** An agent that still configures the runner's client-side compaction has to move to one of the two current options when it upgrades to the releases in the last column.